**One config file, one value to change. Subagent or not? (Claude Managed Agents)**

Not. A small single-step task is a poor fit for a multiagent session, the Managed Agents beta setup in which a coordinator agent hands work to subagents in separate threads.

Each delegation has two costs. There is a round-trip, since the task goes out and the report comes back in a later coordinator turn. There is also a re-briefing, since the subagent has seen none of the coordinator's conversation and needs the path, the constraints and the report format spelled out. For a one-value edit, let the agent make the change itself. If your agent is already a coordinator, state in its `system` prompt what is too small to be worth delegating.